So that a lawyer does not have to re-type positions already written down, Claude checks for existing materials before asking about enforcement or approvals. It requests up to six items, accepted as pasted text, file paths or Drive links: IP clauses from an in-licensing, out-licensing or assignment template, the open source policy, the enforcement playbook, the standard cease-and-desist letter, brand guidelines and the portfolio list. Missing ones can be skipped. This 1-2 minute step is Part 3, "Practice documents," of the ip-legal plugin's cold-start interview in anthropics/claude-for-legal.